To test a provisioning tool offline, a developer at a campsite reservation service needs a realistic fake reply for the call that tells Anthropic about an S3 bucket. His first guess marks the bucket as ready, which isn't what comes back.

Registering a bucket through the Admin API for customer-owned storage in Enterprise Frontier Safeguards (EFS, in beta) returns an External Storage, Anthropic's record of the bucket. These are the fields his test depends on:

```json
{
  "type": "external_storage",
  "id": "estrg_01SDCCSbTxrXDpWc1phhtcfK",
  "status": {
    "type": "pending_configuration"
  },
  "setup_template_version": null
}
```

The full object also carries `display_name`, `provider_config`, `created_at` and `updated_at`. His fixture should nest `pending_configuration` under `status.type` and leave `setup_template_version` as `null`. The tool itself should save the `id`, recognizable by its `estrg_` prefix, because the setup steps that follow use it.